**I'm new to this. If I send a running command to the background, does Claude lose track of it? How do I find out it finished?**

You get a notification when it finishes. In the TypeScript Agent SDK (v0.2.139 or later), the `Query` method `backgroundTasks()` moves running Bash commands and subagents that the turn is waiting on to the background. Three things follow for each backgrounded tool call:

1. The call returns to Claude immediately with a result saying it is running in the background.
2. The turn continues and no longer waits on that task.
3. Claude Code emits an `SDKTaskNotificationMessage` when the task finishes.

Your application can watch for that message type to learn that the backgrounded command or subagent is done.